**Team plan here. Is there a minimum Claude Code version for computer use in the CLI?**

Yes, Team and Enterprise plans need Claude Code v2.1.336 or later. Check what's installed with:

```bash
claude --version
```

Update Claude Code if the number is lower, since an older version is one reason the built-in `computer-use` MCP server can be absent from `/mcp`. That server lets Claude open apps and control your screen on macOS 14 or later. Computer use is in public beta on Team and Enterprise, and the right version isn't sufficient alone: an Owner must also turn the feature on for your organization.